A research manager has heard about a team's new idea in a hallway conversation and has nothing written down to hand over. He can still start the invention-intake skill from Anthropic's claude-for-legal ip-legal plugin with no argument:

```
/ip-legal:invention-intake
```

When no disclosure is pasted or uploaded, the skill has Claude ask seven questions in one batch, not one at a time:

1. What is the invention?
2. What problem does it solve?
3. How does it differ from what existed before?
4. Who invented it, and when?
5. Has it been publicly disclosed, and if so, when and where?
6. Is it in use or planned?
7. What technology area is it in?

Claude then waits for the answers, since the skill forbids proceeding on a half-disclosure. The manager can gather all seven from his team and reply once.